The code for an aquarium-care chatbot names a single Claude model, but a router run by another team sits in front of it, and one turn in a saved chat came from a different provider's model. The developer considers trimming those unexpected turns.

Switches like these are normal on Claude Platform. A router, a fallback after a refusal or a server-side fallback can each change the model without the app asking, and another provider's model can take a turn. The app should go on sending the whole conversation. Preserved thinking, which decides which returned thinking blocks a model can use, drops unusable ones for that request without an error.

Two cases need extra care. A turn containing a `fallback` block follows its own rule about which blocks to leave out, and any switch can select a model that doesn't accept system messages.